# Comparing the three areas of the Claude for Nonprofits plugin

Anthropic's Claude for Nonprofits plugin, released October 26, 2026, groups its skills into three areas.

| Area | Focus | What the skills provide |
|---|---|---|
| Extend your team | Marketing | Campaign plans sized to team bandwidth, drafts in the organization's voice, a second read on content |
| Extend your team | Hiring and people | Job posts with interview guide and scoring rubric, a first-90-days plan, staff answers from the handbook |
| Extend your team | Board and leadership | Board skills gaps, candidate outreach, orientation packets, meeting deck planning |
| Set up Claude responsibly | Context and policy | An organization map, and an answer to "Can I use Claude for this?" based on the organization's own AI policy |
| Fund your mission | Research and selection | Cited research on donors, foundations, companies, and open grants; a breakdown of a forwarded RFP (request for proposals) |
| Fund your mission | Writing and relationships | Requirements lists, first drafts from the organization's material, grant reports with sourced figures, call briefs, write-ups, thank-you notes, donor updates, stewardship plans |

An organization without a policy can use the Claude Academy tutorial "Claude for Nonprofits: Data handling and your AI use policy," which shows admins how Claude handles their data and how to draft and roll out a simple policy.

The skills were built with the Design Partner Circle, roughly 30 organizations, many of them funders, spanning small regional US teams and international organizations in dozens of countries. Their fields include education, economic mobility, health, and humanitarian response. Anthropic revised the skills after fundraisers, operations leads, and chiefs of staff at many of them tested early versions on real work.